**WinGet install of Claude Code**

WinGet installs Claude Code under the package name `Anthropic.ClaudeCode`:

```powershell
winget install Anthropic.ClaudeCode
```

An installation made this way does not auto-update, which sets it apart from the native install. To receive the latest features and security fixes, run the upgrade command periodically:

```powershell
winget upgrade Anthropic.ClaudeCode
```